Marta builds a virtual showroom in Unreal, and her embedded Zoom calls have stopped working. She is about to spend the afternoon stepping through code and wonders whether a quicker check exists first.

The partner-built Zoom plugin in Anthropic's knowledge-work-plugins repository on GitHub includes one: the Meeting SDK Unreal 5-Minute Preflight Runbook. It is meant to be worked through before deep debugging of a Zoom Meeting SDK integration in Unreal. Inside the plugin directory, the file is at:

```
skills/meeting-sdk/unreal/RUNBOOK.md
```

It covers the integration surface, credentials, lifecycle order, event handling, cleanup, quick probes and a short decision tree. The runbook describes itself as a recommended operational convention, not a required skill file. The skill's entrypoint is `SKILL.md`, so Marta can treat the runbook as an optional checklist that sits alongside it.